**Support reply: why `has_more` survived your C# SDK upgrade**

Hello Priyanka,

You reported that after moving to the Anthropic C# SDK 12.44.0, one Claude Files API list call through `client.Beta.Files` lost `has_more` while another kept it. Both results are expected.

Release 12.44.0 is where the C# beta Files namespace stopped sending `files-api-2025-04-14` and began returning the stable namespace's shapes under `Beta`-prefixed type names. Your first call passes no betas, so its list response is `{ data, next_page }`.

Your second call puts `managed-agents-2026-04-01` in `Betas`. With that header, and without `files-api-2025-04-14`, `GET /v1/files` adds `has_more`, `first_id` and `last_id` next to `next_page`; in other respects you receive the stable shapes. The endpoint also continues to accept `before_id` and `after_id`, provided you don't pair them with `page` or `ids[]`. Later Managed Agents beta versions receive the plain shape without this allowance, so plan to page with `page` and `next_page`.

If your code depends on the older types, which matched the `files-api-2025-04-14` shapes, hold the SDK at a release before 12.44.0 until you have migrated off them. The upgrade replaces them with types that match the stable shapes.

You mentioned services in other languages. The same change arrived in Go 1.68.0, Java 2.59.0, PHP 0.45.0, Python 1.2.0, Ruby 1.67.0 and TypeScript 0.122.0. Rust has behaved this way since 0.1.0, its first release.

Best wishes,
Anselm